**Q: Now that Claude has my real records through HealthEx, I can just ask it to diagnose me and tell me what treatment to start, right?**

That isn't what it's for. Even with the HealthEx connector giving it access to your personal health records, Claude isn't designed to provide medical advice, diagnoses, or treatment recommendations. Its role is to help you understand your healthcare and take ownership of it. Good uses include getting a summary of your records, having recent lab results explained, or working out what to ask at your next visit. Always take medical decisions to your physician.